**What is the top-level shape of the List External Keys response?**

*I'm writing types for a small internal client of the Claude API. Does `GET /v1/organizations/external_keys` give back a bare array of keys, or is it wrapped in something?*

It's wrapped. The List External Keys endpoint responds with an object that has two fields. The first, `data`, is an array of `ExternalKey` objects, which are your organization's external key configs. The second, `next_page`, is either a string or null.

Make sure your type for `next_page` allows null. A string there is an opaque cursor that you send as `?page=` to get the following page, and null tells you there are no more results.